**What exactly is the anthropics/claude-plugins-official repo on GitHub?**

It has two roles. First, anthropics/claude-plugins-official is the home of Anthropic's own plugins for Claude. Second, it hosts the `claude-plugins-official` marketplace for Claude Code, from which plugins can be installed directly through Claude Code's plugin system. The repository's README, titled "Claude Plugins", states both roles in its opening line: "Anthropic's own plugins for Claude, and the `claude-plugins-official` marketplace for Claude Code." The repository name and the marketplace name match, and that marketplace name is the part after the `@` when you install something from it with `/plugin install {plugin-name}@claude-plugins-official`.